**Q: For a ratio lesson, I'd expect k12-lesson-differentiation to reach for a double number line or a ratio table. Is that right?**

Yes. Anthropic's k12-lesson-differentiation skill has a table in its math reference that matches each concept type to a primary visual model, and multiplicative, ratio or rate reasoning is paired with a double number line or ratio table. The same table covers other number concepts. Part-whole or additive reasoning goes with a tape diagram or part-whole diagram. Fractions treated as quantities on a number line go with a number line. Area or multiplication structure goes with an area model or array. The table supports rule R4, which accepts visual organizers as below-level scaffolds when they are matched to the mathematical concept.